An inference request sent through an Anthropic Workspace with a user profile attached has to name that profile, every time. Which profile it is can be read from `user_profile_id`, which is null for a Workspace without one. For a user's own labels, a Workspace carries string keys paired with string values, under the rule that no key starts with `anthropic`; these are its `tags`. Both attributes appear on each entry of `items` in the `anthropic_beta_workspaces` data source of the Anthropic Terraform provider.